"Parse the config file" and "You should parse the config file" ask for the same action, but only the first begins with the verb. For instructions written into a plugin's skills, the first form is the recommended one. This preference for verb-first instructions is labeled "Imperative writing style" in the best practices of create-cowork-plugin, a skill from the cowork-plugin-management plugin in Anthropic's knowledge-work-plugins repository on GitHub.